A private music teacher sketches an app for his students. They would log in, upload practice recordings, see their lesson history, and get a reminder by email or on their phone before each lesson. A friend warns him that each of those pieces usually means something running on a server.

Floot, a plugin in the Claude marketplace for building and hosting apps, addresses that worry in its listing. It states that every Floot project comes with a database, user sign-in, file storage, email and push notifications, so the user doesn't need to set up any servers. Those five items match his sketch: sign-in handles the logins, file storage holds the recordings, the database keeps lesson history, and email and push notifications carry the reminders. By Floot's description, they come with each project that Claude builds there.